To check her crossword-hint generator without reaching Claude, a Rust developer wrote a small fake web server that returns canned replies. Maintaining it now takes more time than the tests it serves.

The Anthropic Rust SDK (in beta) offers a ready-made stand-in. The `test-util` Cargo feature, turned on with `cargo add anthropic --features test-util`, adds a mock client named `MockHttpClient`. A test queues responses on the mock, runs code against `api.client()`, and then inspects the requests that the mock recorded:

```rust
use anthropic::{
    transport::mock::MockHttpClient,
    types::messages::{Message, MessageCreateParams, MessageParam, Model},
};

#[tokio::main]
async fn main() -> anthropic::Result<()> {
    let api = MockHttpClient::new();
    api.push_message(Message::mock("Think of a river."));

    let question = MessageParam::user("Hint for 7 down");
    let params = MessageCreateParams::builder()
        .model(Model::ClaudeOpus5_6)
        .max_tokens(1024)
        .messages([question])
        .build();
    let message = api.client().messages().create(params).await?;

    assert_eq!(message.text(), "Think of a river.");
    assert_eq!(api.last_request().json()["max_tokens"], 1024);
    Ok(())
}
```

The first assertion checks the queued reply, and the second checks what the code sent.